**Q: My Salesforce SOQL query returns a picklist's internal value, and I'd rather show the text people see. Is there a function for that? What other functions exist?**

Wrap the field in `toLabel()`, which returns the picklist's label instead of its API value.

The Salesforce API reference in the salesforce plugin of Anthropic's claude-tag-plugins repository lists several more. The date functions are `CALENDAR_YEAR()`, `CALENDAR_MONTH()`, `CALENDAR_QUARTER()`, `DAY_IN_WEEK()`, `DAY_IN_MONTH()`, `DAY_IN_YEAR()`, `DAY_ONLY()`, `HOUR_IN_DAY()`, `FISCAL_YEAR()` and `FISCAL_QUARTER()`. Alongside them are `FORMAT()`, `CONVERTTIMEZONE()` and `convertCurrency()`. The reference writes `toLabel()` and `convertCurrency()` in mixed case and the rest in capitals.